**Q: I've written a callback that screens prompts, but how do I attach it to my Claude Agent SDK agent? And what should I put for `matcher`?**

Leave `matcher` out. `UserPromptSubmit` fires on every prompt, so there is no tool name to filter on. In Python, import `HookMatcher` from `claude_agent_sdk`, wrap your callback in it, and pass it through the `hooks` field of `ClaudeAgentOptions`:

```python
from claude_agent_sdk import ClaudeAgentOptions, HookMatcher

async def my_hook(input_data, tool_use_id, context):
    if "$" in input_data["prompt"]:
        return {}
    return {"decision": "block", "reason": "I need a dollar amount to process this."}

hooked_options = ClaudeAgentOptions(
    model="claude-sonnet-5-5",
    hooks={"UserPromptSubmit": [HookMatcher(hooks=[my_hook])]},
    setting_sources=[],
    permission_mode="default",
)
```

Then open the client with `ClaudeSDKClient(options=hooked_options)`. As of March 9, 2026, a blocked prompt returned an empty `ResultMessage.result` without the reason.